**Q: After I click Add on the QuickDesign connector, do I just sign in with my regular QuickDesign login? I'm hoping there's no token to copy around.**

Yes, your regular login is what you use. Once you click Add, claude.ai opens a popup to `my.quickdesign.io/mcp/authorize`, which shows the OAuth consent screen. If you aren't already logged in to QuickDesign, you sign in there with your normal email and password, or with a magic link. The screen asks you to Allow or Deny the requested access. After you choose Allow, claude.ai gets a token in the background and the connector goes green. That sequence comes from the quickdesign skill's description of connecting claude.ai to QuickDesign's MCP server at `https://app.quickdesign.io/api/mcp`.